Suppose a platform's Python code needs to learn where one of its customers stands with Anthropic's zero data retention (ZDR) approval. The platform keeps a Claude API user profile for that end customer, so it passes the profile's ID to the SDK and examines what comes back:

```python
client = anthropic.Anthropic()
profile = client.user_profiles.retrieve(profile_id)
print(profile.programs)
```

The printed value contains the program statuses, including the data retention exemption. Listing profiles won't serve here, because the list call omits the status, and some `user-profiles-` betas do too. The pieces to remember are `client.user_profiles.retrieve` and the `programs` attribute.